**On-call question: what are the deadlines once Anthropic can't write to our EFS bucket?**

Two clocks matter for Enterprise Frontier Safeguards (EFS, in beta) on Claude Models on Google Cloud (Google managed), where retained prompts and responses are stored in your Cloud Storage bucket. The first is a grace period of up to 24 hours; after it, the affected end customers' requests to the models that EFS covers are refused. The second is 72 hours, and records that can't be written within that time are lost. The runbook action is immediate: restore access to the bucket and tell your Anthropic account team right away. Since the grace period is "up to" 24 hours, don't plan on having all of it.